**Code review: a curl script that finds one user's denied spend limit increase requests**

The change under review calls the Claude API's List Spend Limit Increase Requests endpoint to find one colleague's denied requests. The submitted version was:

```bash
curl -G https://api.anthropic.com/v1/organizations/spend_limit_increase_requests \
    --data-urlencode 'actor_ids[]=dana@example.com' \
    --data-urlencode 'status[]=rejected' \
    -H "Authorization: Bearer $ANTHROPIC_API_KEY"
```

**Comment 1, must fix.** `actor_ids[]` filters by requester, and the strings in that array are `user_...` tagged IDs. An email address is the wrong kind of value, so replace it with the colleague's user ID.

**Comment 2, must fix.** `rejected` is not a `SpendLimitIncreaseRequestStatus`. The `status[]` array accepts `"approved"`, `"denied"` or `"pending"`, and the one wanted here is `"denied"`. Both filters are optional. If the script later needs every status, remove `status[]`, because omitting it returns all of them.

**Comment 3, not blocking.** The script sends no `anthropic-version` header. That header is an optional string on this endpoint, so leaving it off is allowed. The endpoint's example call does send `anthropic-version: 2026-10-21`:

```bash
curl https://api.anthropic.com/v1/organizations/spend_limit_increase_requests \
    -H 'anthropic-version: 2026-10-21' \
    -H "Authorization: Bearer $ANTHROPIC_API_KEY"
```

**Suggested revision**, which adds the two corrected filters to that call:

```bash
curl -G https://api.anthropic.com/v1/organizations/spend_limit_increase_requests \
    --data-urlencode 'actor_ids[]=user_01WxYzAbCdEfGhJkMnPqRsTu' \
    --data-urlencode 'status[]=denied' \
    -H 'anthropic-version: 2026-10-21' \
    -H "Authorization: Bearer $ANTHROPIC_API_KEY"
```

The `Authorization: Bearer` header that reads the key from `$ANTHROPIC_API_KEY` was already correct and stays unchanged.